# Reading a client log: two compactions that produced no summary

The log below comes from a travel-booking agent on `claude-opus-5-6`. It uses a Claude API message thread (beta `message-threads-2026-08-12`) with threshold compaction (beta `compact-2026-01-12`), which summarizes the conversation into a `compaction` block when input tokens reach a trigger.

```
1  continue   block content=null   stop_reason=compaction
2  resend, same previous_message_id
3  continue   block content=null   stop_reason=refusal
4  fare search: latest tool_result status="running"
5  send full conversation, no thread
```

**Line 1.** A `null` value in `content` means the API stopped at the trigger without writing a summary. Nothing from the request was stored.

**Line 2.** A retry is the identical request. For a continue request, `previous_message_id` is unchanged. The API makes another summary call, which might fail again, for example when the request has `tools`, as this one does.

**Line 3.** Safeguards blocked the summary this time. The normal after-a-refusal steps for threads don't apply, because the API stored nothing from the request. A further resend might be refused again, so the other two options are preferred: write your own summary, or drop `thread`.

**Line 4.** The fare search is an async tool call, and its most recent `tool_result` block says it is still running. That rules out a self-written summary. A thread started from such a summary wouldn't contain the call, and the fares arriving later would have no call to answer.

**Line 5.** One option remains. Sending the full conversation without `thread` keeps the running call, and it is the choice whenever a call is running and `stop_reason` is `"refusal"`. This request also accepts `instructions`, which the thread form of the `compact_20260112` edit does not.